To scan a pull request, the GitHub Action of the Claude Security plugin for Claude Code needs a base to compare against. A merge base sha in the probe file's `pull_request.merge_base` field becomes `--base <merge_base>`, and without one the default base order is used. An empty range, with no changed files, ends the run with a one-line statement. Every later step waits for the redactor to finish. The skill that applies these rules is ci-review, and the recipe it follows for this work is scan-changes.